A downloaded plugin zip can go straight back up as a new version, with no edits, under two conditions in a Claude Enterprise organization. The plugin must be organization-owned and sit in a `manual` marketplace, and the archive must satisfy the upload requirements as they stand at the time of the new upload. The round trip works because the Plugins API returns the archive exactly as it was stored from `GET /v1/organizations/plugins/{plugin_id}/versions/{version}/content`.